**Q: Our parent org uses Centralized Management. The Compliance API key that spans all our organizations got disabled. Who do I ping, and where do they click?**

Ask an owner of the parent organization. When the parent organization is enrolled in Centralized Management, a parent organization owner re-enables a disabled key that works across all organizations. The owner does this on the API keys page at `admin.claude.com/api-keys`.

While the key is disabled, the Compliance API returns a 401 `authentication_error` with the message `API key has been deactivated.`, and retrying won't clear it. The same message appears for a deleted key, so have the owner check which state applies. A deleted key cannot be restored and has to be replaced with a new one.